**Q: The same identity provider handles single sign-on for our self-hosted Claude Managed Agents deployment and will now issue agents' tokens for MCP servers. Any risk in doubling up?**

There is one overlap to prevent. If the authorization server that accepts workload authorization grants (the JWTs that the deployment trades for MCP server access tokens) also issues the deployment's single sign-on tokens, get the `audiences` of its `auth.issuers` entry. Keep those values out of the tokens that you issue to agents.

The reason is that agents' tokens are presented to MCP servers. If such a token carried one of those audiences, an MCP server could call the deployment's API. Each agent token should have an audience that only the MCP server in `resource` accepts.